**Q: How does Linear help a project lead keep teammates up to date?**

The Claude Marketplace listing for Linear, a product development system marked "Powered by Claude," names three things under the heading "Keep everyone informed." Teams can use it to summarize progress, to surface blockers, and to draft project updates. The stated purpose is that teammates can see what needs attention. For a lead working with engineering, product, and design colleagues, that covers where the work stands, what is holding it up, and a draft of the update to share. These capabilities are as Linear's listing describes them.